To keep a long turn resumable on Claude Models on Google Cloud (Anthropic managed), it has to pause before minute 30, because a request there can end after 30 minutes with no resumption token to continue from. The default 60-minute server timeout is too late for that. With Resumable Messages (beta) enabled, the fix is a shorter timeout of 15 to 29 minutes, set through the top-level `server_timeout_minutes` field:

```json
{
  "server_timeout_minutes": 20
}
```

A request that reaches the timeout ends in a 200 response with `stop_reason: "server_timeout"`, and it can be resumed if that response has a token.